# Code review: a push-mode notification handler for MCP Events

The handler under review serves push mode of the MCP Events extension (SEP-3415, created 2026-10-05), where a long-lived `events/stream` request delivers events as notifications. It is written in language-neutral pseudocode.

```
on notifications/events/active:
    if truncated: close the stream and open a new one
on notifications/events/error:
    log the error
on notifications/events/terminated:
    log the error
```

**Finding 1: the handler reopens the stream on a gap.** `truncated: true` says that events were skipped, and the server has already recovered. It reset to a position it can serve and put that position in the notification: `notifications/events/active {cursor:<fresh>, truncated:true, _meta.subscriptionId}`. Delivery goes on over the same stream, and a client never reconnects or resubscribes because of this flag. The branch should store the fresh cursor instead. It must also be ready to run more than once, since the notification is sent initially and again mid-stream if a gap occurs.

**Finding 2: termination is handled like a failed event.** The two notifications share one shape, `{error: {code: integer, message: string, data?: object}, _meta: {"io.modelcontextprotocol/subscriptionId": string | integer}}`, but their meanings differ. `notifications/events/error` reports that a single event failed. `notifications/events/terminated` reports that the subscription is over, and a client SDK SHOULD remove that subscription and notify the application.

**Finding 3: the cleanup should be reusable.** Only push mode signals termination with a notification. In poll mode it comes as a JSON-RPC error response to the next `events/poll` request, and in webhook mode as a signed `{"type":"terminated",...}` envelope POSTed to the callback URL.

The revised handler:

```
on notifications/events/active:
    persist cursor
    if truncated: treat as a possible gap
on notifications/events/error:
    log the error
on notifications/events/terminated:
    remove the subscription
    notify the application
```